Before leaving for lunch, Tobias, a mobile developer, starts a long refactor in a Claude Desktop Code session and picks the mode he believes never asks questions. He returns to find the work halted at a permission request for a shell command that looked at something outside his project folders.

Bypass permissions mode does not remove every approval prompt. When `blockReadsOutsideWorkingDirectories` is on and Claude Code's `sandbox.autoAllowBashIfSandboxed` is off, sandboxed commands that read outside the working directories can still prompt the user in that mode. Since `sandbox.autoAllowBashIfSandboxed` is off by default, a device with the read block on meets the second condition unless someone changed it.

For unattended runs under this configuration, Tobias should expect that such a read may wait for him. With `sandbox.autoAllowBashIfSandboxed` set to `true`, most sandboxed commands run without asking, though not all of them.